# Walkthrough: a second target and a late-arriving metric

A developer's accuracy goal for a Claude-powered invoice classifier has plateaued under `/claude-api hillclimb`. This illustrative sequence shows what can follow.

**Proposing a new aim.** Among the guardrail metrics and perf fields not yet tried, latency has the most headroom. The loop proposes a round with the analyzer, the agent that studies failures, pointed at latency and constrained not to regress the accuracy already won. It asks first, since the developer set the goal and may consider it met. Had no metric shown obvious room, stopping would have been justified. The developer agrees.

**Judging the new rounds.** Keep-or-revert rules apply as before, comparing train (cases the analyzer read) with test. One change improves train only, so it is reverted as overfit. Another regresses on train too and is undone before the next round. A third worsens train but improves test, and it survives only because a second run repeats that result.

**Folding in a discovered metric.** A scratch script reveals that the fastest variant often leaves a field blank, which changes the preferred pick. No recommendation is made yet. The blank-field check goes into the runner's grader so that all rows carry it, is declared in `_state.json` under `metrics`, and is applied by re-grading existing variants in place. The report and status table are then rebuilt.

**Recording an aggregate.** Inter-rep consistency also bears on the choice, but a metric like this cannot sit on a single row. A per-variant comparison table goes into `metrics.md`, where the full report viewer renders it. The recommendation comes last.